Halfway through a refactor, Kwame's turn in Claude Code used to die with a 429 error even though his subscription had plenty of usage left. His habit became waiting a minute and typing "try again".

The errors he saw were transient server rate-limit errors: 429 responses unrelated to the user's own usage limit. Claude Code 2.1.199 (July 2, 2026) began retrying them automatically for subscribers instead of failing the turn. The retries used backoff, meaning Claude Code waited between attempts. Kwame can run `claude --version` to confirm he has 2.1.199 or later and drop his manual resend for this kind of error.

The change had two boundaries. It was made for subscribers, and it applied to 429s that had nothing to do with the usage limit, so an error caused by Kwame reaching his limit fell outside it.